Which Haiku model uses the tokenizer found in Claude 4.7 and later models? The answer is Claude Haiku 5.5, the model built for high-volume, latency-sensitive work such as classification, routing, extraction and subagent tasks. A tokenizer is what turns text into countable tokens, and this newer one yields higher counts than Claude Haiku 4.5 does: roughly 30 percent higher for the same input, varying with what the text contains. Anything a developer measures or budgets in tokens shifts as a result.